**Claude Tag: watching related public channels unprompted**

Claude Tag, in which Claude works in Slack channels, received a behavior change in the Claude Code 2.1.273 release (September 15, 2026). Claude began to watch related public channels on its own, where previously it had done so only when asked. An incident channel that a conversation depends on was the example given for such a related channel.